The ap-processor skill, part of Anthropic's small-business plugin in the GitHub repository anthropics/knowledge-work-plugins, checks vendor bills with a three-way match. Each of three documents answers a different question. The purchase order records what was ordered and at what price. The receiving ticket or packing slip records what actually showed up. The vendor bill records what is being charged. A match is clean when all three agree within tolerance, and the skill says such a bill needs no attention beyond a glance.